`@anthropic-ai/sdk/helpers/beta/mcp` is the import path for four helper functions in the Anthropic TypeScript SDK. Each turns Model Context Protocol (MCP) types into Claude API types. `mcpTools` handles tools, `mcpMessages` handles the messages of a prompt, and `mcpResourceToContent` and `mcpResourceToFile` handle resources. Using these beta helpers cuts down the boilerplate that an MCP integration would otherwise need.

```typescript
import {
  mcpTools,
  mcpMessages,
  mcpResourceToContent,
  mcpResourceToFile
} from "@anthropic-ai/sdk/helpers/beta/mcp";
```